After reviewing his holdings in a chat with Claude, an independent trader wonders whether he could go one step further and have Claude buy more shares or transfer some cash from one Clear Street account to another.

He can't do that through the Clear Street Studio connector. According to its Claude marketplace listing, "The connector is read-only. It can't place orders, move cash or change your accounts." What it does is answer questions about his portfolio and activity: holdings, P&L (profit and loss) summaries, positions, orders and executions, account activity over a date range, securities lending data, and the list of accounts and entities he has access to. So he can ask Claude to show yesterday's filled orders, but a new order or a cash movement has to happen somewhere other than the connector.